**Q: I already signed in to Sentry through the Claude Code plugin. The scheduled agent in the Sentry triage quickstart reuses that login, right?**

It does not. Setting up the Sentry triage Managed Agents quickstart (anthropics/claude-quickstarts) involves two OAuth grants. Claude Code's Sentry plugin credential serves the interactive conversation. A second grant, which `oauth_setup.py` saves to the Managed Agents vault, serves the unattended runs. The quickstart's `CLAUDE.md` tells Claude to explain both grants before the second browser window opens. It also tells Claude never to inspect or copy Claude Code's credential storage, and never to put a Sentry token in `.env`, a shell variable or the agent prompt.